**Q: My Claude stream dropped, I asked Claude to continue, and now I have two strings. Do I just put a space between them?**

Not always. The right join depends on where the Messages API stream was cut. If the break fell between two words, the pieces need a space: saved text ending in "appears as" and resumed text starting with "a single" should become "appears as a single". If the break fell inside a word, add nothing: "and distri" plus "butes" should become "and distributes", and a space would split that word in two. Mid-word cuts are possible because the text in one `content_block_delta` event can end partway through a word. Resuming by sending back the saved text works for text only, on Claude 4.6 and later models.